Suppose an agent reading academic literature finds a key researcher whose company deserves a closer look from an agent analyzing industry reports. If discoveries are written straight to a common store, the second agent can see the lead at once, with no coordinator passing it along, and the accumulated findings grow into an evolving knowledge base. Anthropic's April 2026 post on multi-agent coordination uses this research synthesis scenario, which also includes patent and news agents, to illustrate the shared state pattern.